Instructions, tools, and guardrails that an application accumulated for an earlier model are worth re-evaluating when capability rises sharply, since the question of which ones remain necessary is open again. A move from Claude Opus 4.8 to Claude Fable 5 is such an occasion. The newer model also shows several behavioral differences from Claude Opus 4.8, so developers should expect that prompts or the surrounding scaffolding (the setup that runs the model) might have to change.